Five tools appear in the claude.com marketplace listing for an integration that lets users create, edit and manage apps directly from Claude. In the order given, they are `create_base44_app`, `edit_base44_app`, `list_user_apps`, `list_entity_schemas` and `query_entities`. They belong to the Base44 connector, whose tagline is "Build and manage Base44 apps" and whose listing calls Base44 an AI-powered app builder.